Strangers keep asking Eamon for the Claude Code mod he showed in a conference talk, and he can't keep sending archives one at a time. His mod is a plugin whose hooks run when Claude Code events happen, and it currently sits in a private marketplace repository, a listing of plugins that his team installs from.

There are two ways to make a mod available to anyone. One is to make the marketplace's repository public. The other is to submit the plugin to Anthropic's directory, which accepts a mod only from a Verified organization. Eamon isn't part of one, so he makes his repository public, and people install and update the mod with the `/plugin` commands.

He first runs `claude plugin validate` on the mod's directory, since a `name` reserved for Anthropic's own plugins fails validation. Mods need Claude Code v2.1.287 or later.